**Q: Claude Opus 5 and Claude Sonnet 5: one detailed write-up or two?**

Two. Anthropic publishes a system card, its detailed model documentation, for each of them separately. The Claude Opus 5 System Card is at https://www.anthropic.com/claude-opus-5-system-card, and the Claude Sonnet 5 System Card is at https://www.anthropic.com/claude-sonnet-5-system-card. If you are comparing the two models, you will be reading from both documents. This differs from Claude Opus 5.6 and Claude Sonnet 5.6, which share one card. Both version 5 cards are linked from the Model cards page of the Claude Platform documentation at https://platform.claude.com/docs/en/resources/overview.